**Our managed config for Claude Code sets `remoteControlAtStartup` to `true`. Can a single project opt out? And could a project opt in the same way?**

Opting out works, and opting in doesn't. Claude Code honors `remoteControlAtStartup: false` from the shared project file `.claude/settings.json` or from the project local file `.claude/settings.local.json`, even when a managed source, which your organization controls, sets `true`:

```json
{
  "remoteControlAtStartup": false
}
```

A `true` in either of those two files is ignored.

One case is handled separately: a `true` that comes from server-managed settings. If that is how your organization sets the key, read the guidance titled "Enable Remote Control for all sessions" before relying on a project-level `false`.